**Claude Opus 5 printed what looks like a search call in its reply, but nothing ran and there was no error. What happened?**

Check whether thinking is disabled. In that mode, Claude Opus 5 occasionally writes a tool call into its user-facing text when it should emit a `tool_use` block, the structured output for calling a tool. The turn finishes normally and the call is never executed. In an agentic loop the problem carries forward, because the leaked text remains in the conversation history and affects later turns too.

Tool-heavy workloads such as search see this most often. The main mitigation is to keep thinking enabled and use a lower effort level to control token cost.